Wen, an engineer at a printing company, once made her agent's job-cancelling tool wait for confirmation. The team no longer wants that pause, so she deletes the rule from her Terraform file and expects the original behavior to return.

On Amazon Bedrock she cannot count on that. According to the Anthropic Terraform provider's `anthropic_beta_bedrock_agent` documentation, removing `tools.custom.permission_policy` resets it to the default, `always_allow`, except on Amazon Bedrock. There, removing it keeps the current value, but editing or moving the list entry can reset it. Because this resource is a Managed Agents agent on Amazon Bedrock, the exception applies to Wen.

She writes the policy that she wants back into the custom tool's entry:

```terraform
tools = [{
  custom = {
    name              = "cancel_print_job"
    permission_policy = { always_allow = {} }
  }
}]
```